The Definely plugin, a contract review plugin for legal teams in the Claude marketplace, includes three tools whose names concern defined and undefined terms in a contract:

```
get_list_of_defined_terms
get_list_of_undefined_terms
find_undefined_terms_in_this_text
```

One of the three is named for defined terms and the other two for undefined terms. They are part of the 20 tools shown on Definely's listing.